Choosing between Python and Java for a streaming astronomy Q&A bot, a developer wants two things: an instant refusal should always reach a backup model, and the backup should run with its own `output_config`.

The Claude SDKs' client-side fallback middleware (beta) splits into two groups when streaming. Some refusals carry a credit token, which depends on the `fallback-credit-2026-07-01` beta being sent, and others have none.

| When streaming | Python, Go, PHP | TypeScript, C#, Java, Ruby |
| --- | --- | --- |
| No token, before any output | Retried | Returned to the caller |
| Fallback entry fields applied | All | `model` and `speed` only |

Python's `BetaRefusalFallbackMiddleware` meets both goals. Java's `BetaRefusalFallbackInterceptor` would return the tokenless refusal and wouldn't apply the entry's `output_config` on a streamed retry. In both groups, a refusal with a token is retried, and a tokenless refusal partway through the output is returned.